While reviewing a deployment of Claude Desktop on 3P, a cloud platform engineer wants to know which permissions the app requests when staff use Sign in with Google, and whether he can supply a list of his own.

Those permissions are Google OAuth scopes. Left alone, Claude Desktop uses claude.api, or cloud-platform on Vertex AI. To replace the default, he sets `inferenceVertexOAuthScopes` ("Google OAuth scopes"), a string key available since version 1.2581.0. The value is one string with the scopes separated by spaces:

```json
{ "inferenceVertexOAuthScopes": "<scope-1> <scope-2>" }
```

Widening the list has a side effect. With Claude Models on Google Cloud and default scopes, Code sessions over SSH use the Google sign-in. With wider scopes, or on Vertex AI, the token stays on the local computer, and each user runs `gcloud auth application-default login --no-launch-browser` on each Linux or macOS host.